`AUTHRET_NETWORKISSUE` is authentication code 4 in the Zoom plugin's table for the Zoom Meeting SDK for Windows. It signals a network connection problem, and the advice is to check the firewall, proxy settings and internet connection. `AUTHRET_CLIENT_INCOMPATIBLE` is code 16 in the same table. It means that the SDK version is incompatible with the Zoom service, and the solution is to update the SDK to the latest version. The plugin is in Anthropic's knowledge-work-plugins repository.